After a reorganization at an insurance company, Gareth is tidying the admin console. The contractors' Claude Code policy looks obsolete, and he figures he can delete it now and roll it back if someone objects.

That rollback isn't possible. In Claude Code server-managed settings on an Enterprise plan, a group configuration can't be restored once it is deleted. The same holds for the catch-all, the configuration shown as **Everyone else** for members who match no group configuration. The **Restore this version** button brings back an earlier version of a configuration that still exists, and it offers no way back from a deletion.

Gareth should therefore open the contractors' configuration under **Organization settings > Claude Code > Managed settings** on claude.ai and copy its settings first. With that copy in hand, he can delete the configuration and still have the JSON if the group needs it again.